Before a weekly meeting, a sales operations analyst needs to look over her team's automated phone callers: which ones exist, what calls they made, and how much money is left in the account. She only wants to look things up, not change anything. The callers run on Bolna, a voice AI platform for phone-calling agents.

The bolna connector for Claude groups its lookup abilities as read tools, meaning tools that retrieve information. There are six such abilities: list agents, get agent details, list call history, get call details and transcript, list call batches, and get account info and wallet balance.

She can ask Claude to list the agents, then get the details of one, then list call history and open a particular call's details and transcript. Listing call batches and fetching the account info with its wallet balance cover the rest. Creating, updating and deleting agents belong to a separate group, the write tools.